Halfway through a sales cycle, a startup founder named Olu learns that his prospect is also evaluating a rival. He dreads the question "how are you different from them?" because his notes on that company are old and he doesn't want to sound hostile.

During sales preparation, Claude can search the web for a competitor's current positioning and messaging and then create a head-to-head comparison document. Olu continues his deal prep conversation with: "They're evaluating us against [Competitor B]. Search the web to research their current positioning and messaging, then create a comparison doc." He asks it to cover three things: where his company genuinely wins on this buyer's priorities, how to differentiate without attacking, and specific language for handling "how are you different from them?" questions.